No `UnsupportedMCPValueError` is thrown when a tool converted by the beta helper `mcpTools()` hands back a value that the Claude API can't accept. Imagine a search tool on a Model Context Protocol (MCP) server that answers with a resource link, or with content whose MIME type is unsupported. The Anthropic TypeScript SDK's `toolRunner()`, the beta method that runs tools and relays their results, reports the problem to Claude rather than to the calling code. It does so by sending a tool result with `is_error: true`.